**The scriptblock form of install.ps1**

Running `install.ps1` as a scriptblock is the Windows PowerShell way to give the Claude Code native installer a release channel or a version number. The command downloads the script with `irm`, turns it into a scriptblock with `[scriptblock]::Create`, invokes it with `&`, and places the argument last. This installs the stable version:

```powershell
& ([scriptblock]::Create((irm https://claude.ai/install.ps1))) stable
```

Swapping `stable` for a number such as `2.1.89` installs that specific release.